Three decisions shape a custom Claude deployment in the new Microsoft Foundry portal: what to call it, where it is hosted, and what geographic scope it has. The name is the one to settle carefully, because it cannot be changed after creation; left alone, it matches the model ID. Hosting follows from the version you pick. Scope can be Global, while Data Zone requires Azure hosting. These decisions correspond to the **Deployment name**, **Model version** and **Region scope** fields under **Deploy** > **Custom settings**.